The `url` and `file_id` image source types let a request to Claude refer to an image instead of embedding it: `url` points at an image hosted online, and `file_id` points at an upload made once through the Files API. Neither works on Amazon Bedrock, Amazon Bedrock (bedrock-runtime), or Claude Models on Google Cloud (Google managed). These three platforms accept the third type alone, a base64-encoded image embedded in the request body, so an application built on references has to change how it sends images there.